**Turning a memo into slides for the board**

I have a finished memo in Word and the board wants a deck. Our corporate slide template is pretty elaborate. Will Claude handle all of it?

**Answer:** The conversion, yes; the elaborate template, possibly not in full. Claude for Financial Services can convert a Word document or a PDF into a PowerPoint file, and it can create slide decks for boards and investment committees. The known limitation is that PowerPoint creation has limited support for complex templates and formatting. With a template like yours, have Claude turn the memo into a deck, then check how well the formatting held up before it goes to the board.